"Startup Builds: Getting Started with Loops," an on-demand Anthropic webinar led by Mark Nowicki, says that Claude Code has four loop patterns. The session goes through all four types of loops, showing how each one works and what each one is used for. It also covers the choice among them, meaning which pattern to reach for based on the job in front of you.